**Is there one manual tool loop in Go that covers every kind of tool?**

*Hoping to write it once and reuse it everywhere.*

Async tools are the exception. The standard manual loop in Anthropic's Go SDK for the Claude API has four duties: define tools with `ToolParam`, check the response's `StopReason`, execute the tools yourself, and feed `tool_result` blocks back. Each definition is wrapped for the `Tools` slice, where `addTool` is an `anthropic.ToolParam`:

```go
tools := []anthropic.ToolUnionParam{{OfTool: &addTool}}
```

Async tools do need a manual loop, since the beta tool runner doesn't support them, but that loop follows the async-tools pattern instead of this standard one. Plan on a separate implementation for them.